Memory stores are the Claude Managed Agents (beta) resource for persistent cross-session memory. An application attaches one to a session as a resource with `type: "memory_store"`, alongside any files or GitHub repositories the session uses. The per-session ceiling is 8 memory stores. They behave differently when the session's environment is self-hosted (`config: {type: "self_hosted"}`) than when it runs in Anthropic's cloud containers.